**Q: What sort of leftover risks should a trade study memo call out on the design we're picking? And is it worth listing ones that wouldn't change our choice?**

The trade-study-report skill in the Claude for Manufacturing plugin tells Claude to name whatever is still unresolved about the recommended option, and it gives three examples: an untested load case, a supplier not yet qualified for the material, and a tolerance close to demonstrated capability. These belong in the memo's Residual risks section. On the second question, the skill says to name them even when none of them changes the recommendation. Its reasoning is that every design has open risk, and a memo listing none implies that the analysis found none.